A developer at a board-game publisher writes a test plan: add the company's encryption key to Claude Enterprise, withdraw it later, and confirm that last spring's indexed rulebook drafts become locked. The final step rests on a wrong assumption.

Customer-managed encryption keys (CMEK) put an organization's data under its own key, but on Claude Enterprise data written before the key takes effect stays encrypted with Anthropic's key. The key takes effect up to a day after it is added. Content indexed for search before that point remains under Anthropic's key until it's updated or deleted, and revoking the organization's key doesn't lock it.

For the old drafts, the relevant action is updating or deleting them. Chats and project files added or updated after the key takes effect are indexed under the organization's key.